`await` goes in front of the message calls of the Anthropic C# SDK, both `client.Messages.Create(...)` and the beta `client.Beta.Messages.Create(...)`. In a `Program.cs` made of top-level statements (executable lines written directly in the file after the `using` lines), the keyword appears right at file level. The object that the Claude API call returns can then be printed whole by passing it to `Console.WriteLine`.

```csharp
AnthropicClient client = new();

var message = await client.Messages.Create(new MessageCreateParams
{
    Model = "claude-opus-5-6",
    MaxTokens = 1024,
    Messages = [ new UserMessageParam { Content = "Name three rivers." } ],
});

Console.WriteLine(message);
```